Naming a backup model is only half of the setup when a Ruby program wants the Claude API server to handle a Claude Fable 5.2 refusal. The list of backup models goes on the Anthropic Ruby SDK's beta messages call as `fallbacks:`, with entries like `{model: "claude-opus-4-8"}`. The feature is in beta, so that same call also needs its beta header, which is `server-side-fallback-2026-07-01`.

```ruby
response = client.beta.messages.create(
  model: :"claude-fable-5-2",
  max_tokens: 16000,
  betas: ["server-side-fallback-2026-07-01"], # beta header
  fallbacks: [{model: "claude-opus-4-8"}],    # fallback models
  messages: [{ role: "user", content: "Compare these two drafts" }]
)
```